Three screens of a Ruby tabletop-campaign manager want different things from one kind of Claude request. The players' view shows narration as it is written, a debug console inspects everything that passes through, and a session archive stores the finished reply.

The object returned by `client.messages.stream` in the Anthropic Ruby SDK has a reader for each purpose:

- `stream.text` yields text pieces, as in `stream.text.each { |text| print(text) }`, which fits the players' view.
- `stream.each` yields raw events plus helper events on a new stream, including `Anthropic::Streaming::InputJsonEvent` fragments of tool input when the stream was created with `tools:`. This fits the console.
- `stream.accumulated_message` waits for the end and returns the final message, with `content` and `usage`, which fits the archive.

One ordering rule applies: `stream.text` yields nothing after the stream is consumed, so it is called before `stream.accumulated_message`.